**When I take a tool away from Claude, I also want to tell it what to do instead. Two messages, or one?**

One is enough. With mid-conversation tool changes (a Messages API beta that needs a beta header and a supported model such as `claude-sonnet-5-5`), `tool_addition` and `tool_removal` blocks can share a `role: "system"` message's `content` array with `text` blocks:

```json
{
  "role": "system",
  "content": [
    {"type": "tool_removal", "tool": {"type": "tool_reference", "name": "book_table"}},
    {"type": "text", "text": "Bookings are closed tonight. Suggest takeout."}
  ]
}
```

The tool change and the instruction apply from that position onward. Two limits remain: the message has to satisfy the usual placement rules for mid-conversation system messages, and it cannot come directly after a paused turn.